Exception classes in the Claude API SDK were mapped one-to-one to error codes in the update of November 4, 2026: each error code received its own class. Go was the exception, where each error code was exposed as a constant instead. An error code identifies one cause of an API error, which let code handle that cause without parsing the response body. Using them required the latest version of the SDK.